Stored in a database row, a beekeeping supplier's long guide to diagnosing hive problems gets concatenated into every prompt its support app sends to `claude-haiku-5-5`. The developer would rather register the guide once and have Claude consult it when a customer's question calls for it.

A custom Agent Skill does this job. It is a directory with a `SKILL.md` file of instructions plus any supporting files, and for the Claude API it is created and uploaded through the Skills API, the `/v1/skills` endpoints. After the upload, each Messages API request lists it by `type` and `skill_id` in `container.skills`, just as it would list a pre-built Skill like `pdf`, and includes the code execution tool.

The Skill then runs in that tool's sandboxed container, which has no network access and no runtime package installation. Pest charts the guide depends on should be bundled as files, not fetched from the supplier's site.